# The Zoom plugin's Contact Center reference skill

The anthropics/knowledge-work-plugins repository on GitHub includes a partner-built Zoom plugin, a Claude plugin for planning, building and debugging Zoom integrations. Its workflows are implemented as skills under `skills/`. One of them, stored at `partner-built/zoom-plugin/skills/contact-center/SKILL.md`, is named `build-zoom-contact-center-app` and has the slash name `/build-zoom-contact-center-app`.

This is a reference skill for Zoom Contact Center, intended for use after a request has been routed to a contact-center workflow. Its description names the work it supports: implementing app, web or native integrations, engagement context and state handling, campaigns, callbacks, and version-drift troubleshooting.

Three surfaces receive implementation guidance. The first is Contact Center apps that run in the Zoom client, which follow the Zoom Apps SDK path. The second is web channel embeds for chat, video and campaigns. The third is the native mobile SDKs for Android and iOS.

The front matter of the skill lists its triggers. Four of them name the product or its SDK: "zoom contact center", "zcc", "contact center sdk" and "zoom contact center app". Four name topics: "engagement context", "engagement status", "campaign sdk" and "scheduled callback". The remaining two are "getengagementcontext" and "onengagementstatuschange".

Supporting material sits beside `SKILL.md` in the `contact-center/` folder. There is a `RUNBOOK.md`, along with folders for concepts, scenarios, references and troubleshooting. The references cover versioning and compatibility, samples validation, and environment variables with standardized `.env` keys. Each of the `android/`, `ios/` and `web/` subfolders carries its own `SKILL.md`, lifecycle concepts, examples, a reference map and troubleshooting for common issues.